Admin API requests that target admins changed behavior on January 7, 2027, when the API gained the ability to manage admins in most Claude Console organizations. Before then, a request to remove an admin or to change an admin's role failed. Such a request can now succeed. Any script that syncs members from another system should be examined for what it sends about people who hold the admin role.